A homework resource finder for tutors passes `urlPolicy: settings.policy` when it builds its browser. One day the `policy` property is missing, and the agent visits any site without complaint. The developer had expected a lockdown.

In the TypeScript SDK's browser toolset for Claude (beta), a missing property yields `undefined`, which leaves the option unset, exactly as if it had never been passed. Without a URL policy, the SDK checks no URL.

`null` is the value that fails closed: with `urlPolicy: null`, the SDK refuses every `navigate` to a URL. Converting the missing value restores the protection:

```typescript
// MyBrowser is your driver class; backend controls the browser.
const browser = new MyBrowser(backend, { urlPolicy: settings.policy ?? null });
```

In the Python SDK, passing `url_policy=None` has the same refusing effect, so a `None` read from configuration can't leave URLs unchecked by accident.